An IT administrator at a publishing house added one Databricks connector to Claude and considered the job done. Editors can now ask sales questions in plain English, but Claude can't search indexed manuscripts or run the royalty calculation that the data team wrote.

The Databricks setup that Claude Academy describes uses three Databricks servers, and each is added as a separate connector:

1. **Functions Server**: accesses Unity Catalog functions, the organization's custom Python or SQL functions, for calculations, business logic, and data transformations.
2. **AI Search Server**: enables semantic search, meaning search by concept, across indexed documents and datasets.
3. **Genie Agent Server**: translates natural language into SQL for one Genie Agent (formerly called a Genie Space).

The symptoms suggest that only the Genie Agent Server is in place. Royalty logic calls for the Functions Server, and manuscript search calls for the AI Search Server.